A Claude customer who has contested a charge with their bank and then asks Support for a refund will find that the team can't process it yet. The funds in question were pulled back as soon as the charge was disputed. Anthropic can process a refund once the customer withdraws the claim; alternatively, the customer continues with the bank until it is resolved. The block lasts as long as the payment has a pending dispute.